The web framework behind a board-game café's booking assistant tidies URLs by sending `/hooks/agent` on to `/hooks/agent/`. Browsers handle the extra hop without complaint. The developer registers the version without the slash for agent notifications, and the handler never runs once.

Claude Managed Agents webhooks need a URL that answers directly. Anthropic never follows redirects, and any `3xx` response disables the endpoint immediately, on the first attempt. A response that triggers auto-disable is not retried, so the usual limit of three attempts does not come into play. The endpoint is left with this `disabled_reason`:

```
auto-disabled: endpoint URL returned a redirect (3xx)
```

The fix is to make the registered address the exact one that handles the POST, trailing slash included, and then reverse the disable from the Console. Events emitted while the endpoint was disabled are not replayed, so sessions from that period have to be fetched.